**New to this. I'm logging token usage for a multi-turn chat on the Claude API with prompt caching on. What should good numbers look like?**

Watch how the three fields of the response `usage` object move from turn to turn:

- `cache_read_input_tokens` should cover the whole prior prefix, so it grows with each turn.
- `cache_creation_input_tokens` should be roughly the previous assistant output plus the input you just appended, which is small relative to the conversation.
- `input_tokens` should hold only the tail after the last breakpoint, the final `cache_control` position in the prompt.

Rising reads, modest writes and an uncached count limited to that tail are the signature of a healthy loop. Writes near the full conversation size on every request indicate a problem.